**Worked example: named entity recognition as JSON with Claude**

Named entity recognition finds the people, organizations and places in a text. The Claude Cookbook recipe "Extracting structured JSON using Claude and tool use" (April 3, 2024) does it in Python with a custom tool. Its environment is installed with `%pip install anthropic requests beautifulsoup4`, and one setup block serves all of its examples:

```python
import json
import requests
from anthropic import Anthropic
from bs4 import BeautifulSoup

client = Anthropic()
MODEL_NAME = "claude-haiku-5-5"
```

The tool, `print_entities`, has one required field, an `entities` array. Each item is an object with three required strings: `name`, `type` and `context`.

```python
tools = [
    {
        "name": "print_entities",
        "description": "Prints extract named entities.",
        "input_schema": {
            "type": "object",
            "properties": {
                "entities": {
                    "type": "array",
                    "items": {
                        "type": "object",
                        "properties": {
                            "name": {"type": "string", "description": "The extracted entity name."},
                            "type": {
                                "type": "string",
                                "description": "The entity type (e.g., PERSON, ORGANIZATION, LOCATION).",
                            },
                            "context": {
                                "type": "string",
                                "description": "The context in which the entity appears in the text.",
                            },
                        },
                        "required": ["name", "type", "context"],
                    },
                }
            },
            "required": ["entities"],
        },
    }
]
```

The labels PERSON, ORGANIZATION and LOCATION are example values inside the `description` of `type`. Descriptions are where this recipe puts guidance on values, including score ranges and length limits in its other tools.

The request allows 4096 output tokens through `max_tokens` and carries the prompt as one user message:

```python
text = "John works at Google in New York. He met with Sarah, the CEO of Acme Inc., last week in San Francisco."
query = f"""
<document>
{text}
</document>
Use the print_entities tool.
"""
response = client.messages.create(
    model=MODEL_NAME, max_tokens=4096, tools=tools, messages=[{"role": "user", "content": query}]
)
```

Before scanning `response.content`, the code sets `json_entities = None`, and it prints "No entities found in the response." if no matching `tool_use` block appears. The sample run with `claude-haiku-5-5` returned six entities, among them `{'name': 'Google', 'type': 'ORGANIZATION', 'context': 'John works at Google in New York.'}`.